Registration or preregistration must come before an infringement suit is filed, under *Fourth Estate Public Benefit Corp. v. Wall-Street.com, LLC*, 586 U.S. 296 (2019), and circuits differ in how they analyze substantial similarity. The claim-chart skill in Anthropic's claude-for-legal repository attaches both warnings to a baseline of just two elements: the plaintiff owns a valid copyright, and original constituent elements of the work were copied. That baseline, drawn from 17 U.S.C. § 501, is its template for copyright infringement.